An IT administrator at a logistics company has asked engineers in a chat message not to run Claude Code with approvals turned off. Some do it anyway, and he wants a setting that blocks the behavior.

Claude Code has a managed setting for this. Setting `permissions.disableBypassPermissionsMode` to `"disable"` in managed settings prevents engineers from using the `--dangerously-skip-permissions` flag at all:

```json
{
  "permissions": {
    "disableBypassPermissionsMode": "disable"
  }
}
```

Managed settings are organization policy. On Linux, Claude Code reads them from `/etc/claude-code/managed-settings.json` and applies that file at the highest precedence in the settings hierarchy. In a dev container, the Dockerfile can copy the file into place, but anyone with write access to the repository can change or remove that step. To keep the policy out of the repository, he can deliver it through server-managed settings instead.